A product launch is two weeks away, and the operations director at a software startup expects her team to lean heavily on Claude. She sees the prepaid balance shrinking and wonders whether she must wait for renewal to top it up. She doesn't have to wait. On a self-serve Claude Enterprise plan, usage is prepaid in credits, and after setup more credits can be purchased at any time. The place to do it is Organization settings > Usage. The purchase is open to Owners, Primary Owners, and custom roles that have the Billing permission set to "Can manage". If she holds one of those roles, she can buy the credits herself ahead of the launch. Otherwise she needs a colleague who does. Buying early matters, because usage stops when the credits run out.